**Which headers does the Archive Tunnel endpoint accept?**

*I'm writing a thin HTTP wrapper around the Claude API's tunnel archiving call. What headers should the wrapper expose, and which of them can callers skip?*

For `POST /v1/tunnels/{tunnel_id}/archive`, which archives an MCP tunnel, plan for three Anthropic headers. `anthropic-version` is an optional string, and so is `anthropic-workspace-id`; callers can leave either one out. `anthropic-beta` is typed as an optional array of `AnthropicBeta` values, but don't treat it as skippable: the Tunnels API is in research preview and requires the header to carry `mcp-tunnels-2026-06-22`. Having the wrapper set that value on every call is the simplest approach. Credentials are sent as well, for example with `Authorization: Bearer $ANTHROPIC_API_KEY`.